Run, deny, or pause for approval: those are the three outcomes when the Claude Managed Agents server judges each tool call itself, whether the call is to an agent tool or an MCP tool. To see how a call was judged, read `evaluation` next to `evaluated_permission` in the `agent.tool_use` or `agent.mcp_tool_use` event. The permission policy behind this joined the existing policies on September 10, 2026, under the name `auto`.